`client.on` and `client.off` are the two calls that manage event handlers in the Zoom Video SDK for Web. The first registers a callback for a named event, and the callback receives that event's payload. The second unregisters a handler from the named event. Both appear at the top of the events reference in the Video SDK skill of the Zoom plugin, a partner-built Claude plugin in Anthropic's knowledge-work-plugins GitHub repository.

```javascript
// Register
client.on('event-name', (payload) => { /* handle */ });

// Unregister
client.off('event-name', handler);
```